# Worked example: verifying all four policy keys on one laptop

An administrator has deployed Anthropic's sample Claude Desktop policy to a managed laptop that runs Cowork (local mode), local Cowork sessions in Claude Desktop, under the HIPAA configuration. She quits and reopens the app, then checks each key.

**`isDesktopExtensionEnabled`.** At `false`, this key keeps installed desktop extensions from loading and blocks new installs. In a browser on the laptop, she opens the **Extensions** page in **Settings** (claude.ai/desktop/settings/desktop/extensions). Claude Desktop shows "Extensions are disabled on this device".

**`isLocalDevMcpEnabled`.** This check comes only after the previous one passes. She opens the **Local MCP servers** settings (claude.ai/desktop/settings/desktop/developer) in the browser, and Claude Desktop displays a notice that developer MCP servers are disabled on this device.

Both results prove that a feature is off, without saying which setting did it. She therefore selects **Help > Troubleshooting > Generate Diagnostic Report**, clicks **Export to file**, and opens `managed-config.txt` inside the `.zip`. Both keys appear with their values, and neither is marked as a default, so the policy set them. A report lacking that file would have meant that Claude Desktop read no key from the policy.

**`otlpContentCapture`.** She runs a Cowork task and reads the events at the OpenTelemetry collector that her organization set up for Cowork monitoring. They hold no prompt text, model responses or tool inputs, as `[]` allows metadata only. Had the key been unset or an empty string, the events could have included all three.

**`forceLoginOrgUUID`.** She signs in with an account outside the organization and gets "This account is not approved by your enterprise admin".